Datadog Agent Observability traces agent execution through tools and services. Anthropic listed it under development infrastructure for engineering teams when it announced new Claude Marketplace products on November 4, 2026. In Anthropic's description, the product surfaces production patterns and recommends fixes, which helps teams improve agent quality, performance and cost efficiency.